**VS Code additions in Claude Code 2.1.275**

The Claude Code extension for VS Code gained several features in version 2.1.275. The proposed-change diff tab now has accept and reject buttons under each change, so an edit can be reviewed change by change. The Memory dialog lets a user view, edit and delete a saved memory. An attached image can also be sent without typing any text.